**Q: People at my company keep mentioning Claude Tag. What is it, exactly?**

Claude Tag is a way to work with Claude inside Slack. You tag @Claude into a conversation, and it takes on real work, drawing on your organization's tools and on the shared context around that conversation.

Three traits describe how it operates. Claude works under an identity of its own. It builds context over time by remembering relevant information from the channels it's in. And it can follow up without being prompted again.

Claude Tag is in beta and is offered on the Team and Enterprise plans. Slack is where it works today, so your team can hand Claude tasks without leaving the workspace.